When a Claude Enterprise organization wants a person's access to follow their group memberships and custom roles, the role to assign that member is "Custom." This choice is offered on Enterprise plans. Checking the outcome is done from the member's row: the "⋮" menu at its right side contains an option that displays precisely what the member is able to access, and it is labeled "View effective role."